In `.env`, `CMA_SANDBOX_WORKSPACE_KEEP` lets a Docker Compose deployment of self-hosted Claude Managed Agents keep session workspaces for less time. After an upgrade from 0.16.0 or earlier, each session's `/workspace` usually stays for 7 idle days, and you need to leave disk space for it. A value such as `3d` shortens that period:

```
CMA_SANDBOX_WORKSPACE_KEEP=3d
```